For a greenhouse advice tool, growers should see the recommendation on screen while Claude's reasoning goes to a log that the agronomist reviews. The Rust backend needs to tell the two apart.

With extended thinking turned on, a Claude API response holds them as different content blocks. In the Rust SDK (the beta `anthropic` crate), the code loops over `&message.content` and matches the `ContentBlock` enum. A `Thinking` variant carries its words in `block.thinking`, and a `Text` variant in `block.text`.

```rust
use anthropic::types::messages::ContentBlock;

for block in &message.content {
    match block {
        ContentBlock::Thinking(block) => eprintln!("log: {}", block.thinking),
        ContentBlock::Text(block) => println!("{}", block.text),
        _ => {}
    }
}
```

The final `_ => {}` arm cannot be dropped. It is always required, even when every variant known today is listed, because the API can add new `ContentBlock` variants.